**I'm making my first scheduled task in Claude Code and can't find where to pick the permission mode. Also, is this a cut-down Claude, or can it really run things?**

There is no permission mode to pick when you create a cloud scheduled task, so you haven't missed a setting. As for capability, every run is a full Claude Code cloud session that works autonomously. It executes shell commands, calls whichever connectors you included, and uses skills, including those committed to the repository that it clones. For a task in a project, check which threads load those skills. Autonomous doesn't mean that a run never pauses: permission prompts can still make a run stop and wait for you. Cloud scheduled tasks in Claude Code are in research preview.